Teams that work in Ironclad, Agiloft, Salesforce or HubSpot will see those products in the connector table of Anthropic's Legal Productivity Plugin (knowledge-work-plugins repository), but only as options: the "Included servers" column is blank for their categories. Salesforce and HubSpot belong to the CRM category, written `~~CRM` in plugin files. Ironclad and Agiloft belong to CLM, whose placeholder is `~~CLM`.